`marketplace_id` is an optional field of `POST /v1/organizations/plugins` (Plugins API, Claude Enterprise organizations only) that selects where the new plugin goes. It must identify an organization-owned `manual` marketplace. Left out, it defaults to the organization's library marketplace, created on first use. Three errors relate to it. A member's personal marketplace returns `403`. An ID that is not one of your organization's marketplaces returns `404`; take the ID from `GET /v1/organizations/plugin_marketplaces`. A marketplace synchronized from Git, or already holding 1,000 plugins, returns `400`; upload to another `manual` marketplace or change the repository instead.